**Calling Get File Metadata with curl**

Get File Metadata in the Claude API can be called with curl against `https://api.anthropic.com`. The file ID goes at the end of the path, the `anthropic-version` header is set to `2026-10-21`, and the API key is sent as a bearer token in the `Authorization` header.

```bash
curl https://api.anthropic.com/v1/files/$FILE_ID \
    -H 'anthropic-version: 2026-10-21' \
    -H "Authorization: Bearer $ANTHROPIC_API_KEY"
```